A product manager at a company that sells media players asks whether, after distributing GPLv3 software, the company can use laws against breaking digital locks to stop customers who modify that software.

Section 3 of the GNU General Public License v3.0, titled "Protecting Users' Legal Rights From Anti-Circumvention Law", restricts this. No covered work (the Program or a work based on it) shall be deemed part of an effective technological measure under any law fulfilling article 11 of the WIPO copyright treaty adopted on 20 December 1996, or under similar laws that prohibit or restrict circumvention.

Anyone who conveys a covered work, meaning enables others to make or receive copies, also waives the legal power to forbid circumvention of technological measures, to the extent that the circumvention is effected by exercising rights under the license. The anthropics/skills repository reproduces GPLv3 in `THIRD_PARTY_NOTICES.md` as the license for FFmpeg 7.0.2.